While reviewing costs for a podcast show-notes generator, a developer finds that the bill runs 10 percent above his estimate on every line: input, output and cached text. A template he copied for his Claude Sonnet 4.6 requests contains this setting:

```
inference_geo: "us"
```

That value of the `inference_geo` parameter requests US-only inference. For Claude 4.6 and later models, it applies a 1.1x multiplier to all token categories: input tokens, output tokens, cache writes and cache reads. Claude Sonnet 4.6 input at $3 per million tokens becomes $3.30, and output at $15 becomes $16.50.

Global routing is the default and uses standard pricing. If the generator has no reason to stay US-only, he can drop the setting or use `inference_geo: "global"`. On Claude Haiku 5.5, the 1.1x multiplier also applies to the higher prices charged for prompts over 100,000 tokens.